**The one case where traffic leaves the FedRAMP High boundary**

Only one kind of traffic exits the Claude for Government FedRAMP High boundary: calls to the search provider's API. The provider is under a zero-data-retention agreement with Anthropic. An administrator has to acknowledge a disclosure that covers the flow before the feature can be used in Claude Desktop. The feature is web search, which Anthropic runs inside the boundary and which comes built in, with no connector to obtain. Administrators switch it on, and acknowledge the disclosure, at the **Web search** card on the Config page.